**Using a test-case failure as the next idea**

*Our results page shows one test-split case dropping in the latest round of a Claude API eval hillclimb. Can the session that proposes changes look into that case and fix it next round?*

No. A hillclimb splits its eval cases into a train set and a held-out test set, and the held-out set has to stay held out. The session that proposes changes must not see held-out content, and nothing a results page shows about a test case may feed the next change. That includes the drop you noticed. The same rule limits what the page may display: test-split transcripts, artifacts and judge explanations appear only as links.